**Holiday freeze for a cron agent: how, and what happens afterward?**

*Hi all! The office closes for ten days, and nobody will read the summaries our Claude Managed Agents deployment writes every morning. Can I switch it off and on again? And will ten summaries land at once in January?*

Yes to the first, no to the second. A scheduled deployment in Claude Managed Agents (beta) is suspended and resumed with a pair of endpoints:

```
POST /v1/deployments/{deployment_id}/pause
POST /v1/deployments/{deployment_id}/unpause
```

Pausing suppresses the scheduled triggers and is reversible. Unpausing continues from the next occurrence of the cron schedule and does not backfill what the pause suppressed. The ten skipped mornings stay skipped, and you get one summary at the first scheduled time after you unpause.